A failed attempt to add a Workspace member through the Claude API falls into one of two groups. It may be one of the general HTTP errors that any method can return, or it may be an error specific to Create Workspace Member, namely `sandbox_egress_restricted` at status 403 or `workspace_member_limit_exceeded` at status 400. The specific codes are read from the response body, at `error.details.error_code`.